A job posting may omit both the salary and the work arrangement, and a Claude structured outputs schema (JSON outputs or strict tool use) allows null for each in its own way:

```json
{
  "type": "object",
  "properties": {
    "salary": { "type": ["number", "null"] },
    "arrangement": {
      "anyOf": [
        { "type": "string", "enum": ["remote", "onsite"] },
        { "type": "null" }
      ]
    }
  },
  "required": ["salary", "arrangement"],
  "additionalProperties": false
}
```

The plain field lists `null` among its types. A schema with `enum`, `const`, or `allOf` needs the `anyOf` form. Together they replace OpenAPI's `nullable`, which gets a 400 error. Claude 5.5 and earlier models have some differing rules and limits.